Twenty-five chart files is the minimum a chart set must reach before an equity research report can be assembled under the initiating-coverage skill. The files also need print quality at 300 DPI, names in the form `chart_##_description.png`, a zip package, and an index that lists them by category. Every image has to display properly when opened. These conditions form the verification that closes Task 4, Chart Generation, and precedes Task 5, Report Assembly, in this equity-research plugin skill from the anthropics/financial-services repository.